Promoting a service account to workspace admin from the command line takes one Claude API request whose JSON body sets `workspace_role` to `"workspace_admin"`. The `Authorization: Bearer` header has to carry an `org:admin` OAuth access token, never an Admin API key, even though the variable below is called `$ANTHROPIC_API_KEY`.

```bash
curl https://api.anthropic.com/v1/organizations/workspaces/$WORKSPACE_ID/service_accounts/$SERVICE_ACCOUNT_ID \
    -H 'Content-Type: application/json' \
    -H 'anthropic-version: 2026-10-21' \
    -H "Authorization: Bearer $ANTHROPIC_API_KEY" \
    -d '{"workspace_role": "workspace_admin"}'
```

This curl command calls Update Service Account Workspace Member, an endpoint of the beta organization API.